**Q: I'd like Georgia in my deck. I gather the pptx skill lets Claude use it but distrusts the preview for it. Have I got that right?**

Yes. Georgia is one of the fonts that the pptx skill in Anthropic's anthropics/skills repository calls QA-unreliable, because its substitute in the LibreOffice-rendered preview has different widths. The others are Trebuchet MS, Impact, Arial Black, Garamond, Consolas and Palatino Linotype. Calibri Light is treated the same way, since its substitution varies by environment. These fonts are fine for titles and accents with slack.

When a user requests a font outside the skill's safe list, Claude is told to use it where asked, give those containers about 10% extra slack, and not trust the preview's text-fit on those elements.